# Export formats in the Google Drive API v3, compared by file type

Google Workspace files are converted to other formats with `files.export`, called as `GET /files/{fileId}/export` with a required `mimeType` param and a 10 MB maximum. The endpoint reference in the google-drive-api skill, part of the google-drive plugin in Anthropic's claude-tag-plugins repository, lists the allowed targets for each type.

| Type | Allowed `mimeType` targets |
|---|---|
| Docs | `text/plain`, `text/markdown`, `text/html`, `application/zip` (HTML), `application/rtf`, `application/pdf`, `application/epub+zip`, `application/vnd.oasis.opendocument.text`, `application/vnd.openxmlformats-officedocument.wordprocessingml.document` (.docx) |
| Sheets | `text/csv` (first sheet), `text/tab-separated-values`, `application/pdf`, `application/zip` (HTML), `application/vnd.oasis.opendocument.spreadsheet`, `application/vnd.openxmlformats-officedocument.spreadsheetml.sheet` (.xlsx) |
| Slides | `text/plain`, `application/pdf`, `application/vnd.oasis.opendocument.presentation`, `application/vnd.openxmlformats-officedocument.presentationml.presentation` (.pptx) |
| Drawings | `image/png`, `image/jpeg`, `image/svg+xml`, `application/pdf` |
| Apps Script | `application/vnd.google-apps.script+json` |

PDF is the most widely shared target: Docs, Sheets, Slides and Drawings all accept `application/pdf`, and only Apps Script does not. Plain text is available for Docs and Slides. Zipped HTML is offered for Docs and Sheets, while Markdown, RTF and EPUB appear only in the Docs list. Drawings are the one type with image targets, and Apps Script has a single JSON target. A CSV export of a spreadsheet covers the first sheet only.

The same information can be fetched live with `GET /about?fields=exportFormats`.

Export also differs from other per-file calls in how it treats shared drives. Get, update, copy, delete and download calls on a shared-drive file take `supportsAllDrives=true`, but `files.export` does not accept that parameter.